**`ant apply` with no arguments**

`ant apply` run without arguments reconciles every file tracked by `claude-lock.json`, the lockfile that records the ID of the Claude API resource each file created.

```bash
ant apply
```

When run at a terminal, the command also lists untracked resource files under the lockfile's directory and offers to add them. `ant apply` is available in `ant` CLI version 1.30.0 or later.